The cmo-studio component is part of CMO Studio, a plugin in the Claude marketplace. Its description says to use it when a user wants to put an app, website or bot online or asks where to host it. The examples it gives include deploying a Flask, Django, FastAPI, Node.js or Python project, running a Telegram bot 24/7, and GDPR-ready hosting.